**Eight confident cards beat a padded deck**

Eight cards is the right delivery when eight is all that a student's study material can confidently support, even if the requested count was higher. Filling the gap would mean guesses laden with `[VERIFY]`, the flag marking rules that still need checking, and such padding is judged worse than a short deck. This refusal to invent cards for the sake of a number is an instruction to Claude in the flashcards skill of the law-student plugin, from Anthropic's claude-for-legal repository.